Rafael, the Primary Owner of a software company's Claude Enterprise organization, gets a ticket: a product manager can't get Claude to browse in the desktop app's side panel. He opens **Organization settings > Capabilities** and sees that **Built-in browser** is on, so the ticket makes no sense to him at first.

That organization switch isn't the only control over Claude's built-in browser, the browser inside the Claude desktop app. Two Claude Code managed settings can also restrict it or turn it off. Rafael's next step is to ask the team that maintains the company's Claude Code managed settings whether either one is in use, and to check how they apply to Cowork and chat. An administrator on a Team or Enterprise plan who audits browser access should look in both places.